# The five SEC data sources in the Archil EDGAR demo, compared

`seed.py`, the loader in the Archil EDGAR demo of anthropics/claude-quickstarts, downloads three quarterly series and two bulk indexes onto an Archil disk, working from a single sandbox that mounts the disk exclusively.

| Data | Coverage | Size |
|---|---|---|
| Insider transactions data sets | Every Form 3, 4 and 5 since 2006 | About 10 MB zipped, 100 MB unpacked per quarter; 80-odd quarters |
| Financial Statement Data Sets | Every number in every 10-K and 10-Q since 2009 | About 640 MB a quarter |
| Form D data sets | Private offerings since 2008, with officers and directors of the companies raising money | Quarterly |
| `submissions.zip` | Every company's complete filing history | About a million JSON files, 5 GB |
| `companyfacts.zip` | Every XBRL financial fact | 20k files, 18 GB |

The insider series loads first and arrives as tab-separated tables. Within a quarter, `ACCESSION_NUMBER` is the join key among `REPORTINGOWNER.tsv` (the filer's CIK, name, relationship and title), `SUBMISSION.tsv` (the company) and `NONDERIV_TRANS.tsv` (the trades). That join links a person to their companies and onward to the other people there.

Coverage differs for private companies. Insider filings exist only for SEC registrants, while a private company may still turn up in Form D. The demo's agent says what the data cannot show.

The bulk indexes let an agent move from an insider to the company's proxy statements and 8-Ks, fetch the ones it needs from sec.gov, and set trades against the financials.

Everything together is about 70 GB and loads in an hour or two. Setting `EDGAR_FROM=2021q1` shortens the quarterly series to five years, and later runs download only quarters that are absent. `SEC_USER_AGENT` has to be in `.env`, as the SEC demands a `User-Agent` that names you.